**`client.messages.create(...)` and rejected requests in Python**

`client.messages.create(...)` in the Anthropic Python SDK raises an exception when the API refuses a request, as Claude Sonnet 5.5 does for a legacy thinking configuration or an oversized prompt. A `try` / `except Exception as e` block catches it. Printing `e` displays the error code (400), an error object containing `type` and `message`, and a `request_id`.

```python
import anthropic

client = anthropic.Anthropic()

try:
    client.messages.create(
        model="claude-sonnet-5-5",
        max_tokens=4000,
        thinking={"type": "enabled", "budget_tokens": 1024},
        messages=[{"role": "user", "content": "Explain quantum computing."}],
    )
except Exception as e:
    print(e)
```